Suppose your sole profile in the `ant` CLI for the Claude API is the one that you used to sign in with the `org:admin` scope. The normal cleanup, returning to the profile that was active earlier, has no target. To keep the admin profile from lingering as the active one, clear everything instead: tokens are revoked on the server, and all profiles and credentials are removed. The command for that case is `ant auth logout --all`.

```bash
ant auth logout --all
```